A neuroscientist reasons that because his research assistant was installed on his own laptop, the papers and plots it read must have stayed there. A colleague doubts it, and they want the argument settled.

The colleague is right. Every time Claude responds, the Claude Science desktop app sends Anthropic a request carrying the conversation so far, over TLS and signed in with the member's Claude account. That request includes the member's prompts, the contents of files Claude has read (PDFs included), code and command output, connector results, images Claude is shown, and recalled memory facts. Anthropic keeps these as model-call logs. A PDF stored on the laptop thus has its contents sent once Claude has read it. Access to the standalone app ended on December 16, 2026, or January 8, 2027 for Enterprise.